When a self-hosted runner is being set up for Claude Code on macOS or Linux, the environment key can be entered at a terminal prompt that appears ahead of Claude starting and conceals the key as it is pasted. Version 2.1.332 made this change, which applies when no arguments are passed to `claude self-hosted-runner setup`.